Suppose the MCP servers in your private network are being shut down for good, and the MCP tunnel that routes traffic to them has no further use. You want it to refuse connections right away and never reopen. **Rotate token** doesn't do this: it replaces the tunnel token and leaves established cloudflared connections intact. The Claude Console action with an instant, irreversible cutoff of incoming connections is archiving. MCP tunnels on Claude Platform are in research preview.